**The agent gave up on an error. Do I nudge it or leave it alone?**

*My Claude Managed Agents (beta) session has dynamic workflow runs and just idled with `retries_exhausted`.*

Watch what the session does next. If it returns to `running` on its own, the agent is taking its turn on a run's ending notice (what the server sends the agent when a run ends), so wait for the next idle. If it stays idle, treat this as a failed agent turn. You can send a `user.message` to let the agent go on, shown here with the Python SDK:

```python
client.beta.sessions.events.send(
    session.id,
    events=[{"type": "user.message", "content": [{"type": "text", "text": "Please continue."}]}],
)
```

Alternatively, read each run's result from that run's `workflow_run.status_ended` event.